**Calling Claude from Python in a federated pod without passing credentials**

Python code in a Kubernetes pod can call the Claude API with no credentials in its source when the pod authenticates through Workload Identity Federation, using its projected service account token. The pod spec provides `ANTHROPIC_IDENTITY_TOKEN_FILE`, `ANTHROPIC_FEDERATION_RULE_ID`, `ANTHROPIC_ORGANIZATION_ID`, `ANTHROPIC_SERVICE_ACCOUNT_ID` and `ANTHROPIC_WORKSPACE_ID`. Since the Anthropic Python SDK finds these in the environment, the constructor is an empty `anthropic.Anthropic()`, followed by `client.messages.create`.

```python
import anthropic

client = anthropic.Anthropic()

message = client.messages.create(
    model="claude-opus-5-6",
    max_tokens=1024,
    messages=[{"role": "user", "content": "Is the inference worker connected?"}],
)
print(next(block.text for block in message.content if block.type == "text"))
```